Measuring prompts for an amateur astronomy app, a developer finds that the telescope control tools have long schemas and take up about 14k tokens on every request, although a typical question touches only one or two of them. A second feature in the same app, a moon phase lookup, has a definition of under 100 tokens.

On Claude Platform, definition size is one signal for choosing the tool search tool, which lets Claude load tool definitions on demand through the Messages API. It fits when definitions consume more than 10k tokens, as the telescope tools do. Marking them `defer_loading: true` and adding the search tool keeps them out of context until Claude finds them.

Standard tool calling is better when definitions total less than 100 tokens, so the moon phase feature stays as it is. The same holds whenever every tool gets used in every request.